Which Secrets a deployed Claude Enterprise MCP tunnel depends on varies with the certificate option. Every Kubernetes install keeps `tunnel-connect`. An install whose `values.yaml` names `tunnel-tls` (for **Your own server certificate**) or `tunnel-ca` (for **Your own CA**) keeps that Secret for as long as it's named there. Installs on **Setup token** or **Your own CA** also rely on a stored CA key to renew the server certificate, and the Secret containing that key, which must not be deleted, is `mcp-tunnel`.